The `financial-statements` skill in Anthropic's finance plugin (knowledge-work-plugins repository) ends its indirect-method cash flow reference format with four lines that come after operating, investing and financing activities. The effect of exchange rate changes on cash is shown first, followed by the net change in cash and the opening and closing balances:

```
Effect of exchange rate changes on cash

Net Increase (Decrease) in Cash and Cash Equivalents
Cash and cash equivalents, beginning of period
Cash and cash equivalents, end of period
```